# Reference note: keys, compute plugins and package mirrors in Claude Science

Saved credentials and several compute settings from the standalone Claude Science app don't come over automatically when you add your work to Claude. What you can do about each depends on its type.

## API keys and passwords

Whether a key can be restored depends on whether a plugin lists its site. For a listed site, save the API key again in Claude; on Team and Enterprise, the admin has to turn this on first. One rule is easy to miss: while the site is in your allowed websites, Claude doesn't use the saved key. Passwords and API keys for sites that no plugin lists don't come over and aren't available in Claude yet. Some of those services let you sign in instead.

## Modal and BioNeMo NIM

Connections to these two services are set up again, and the Claude Directory has a new plugin for Modal and another for NVIDIA BioNeMo NIM. You keep your Modal account, images and data.

## Package mirrors and local code

Package mirror settings saved on your computer stay behind, but you can use a package mirror in the virtual machine on your own computer. That virtual machine belongs to local execution: for smaller jobs, Claude Science can run code on your computer through the Claude desktop app, which keeps data loaded longer than the cloud does. Enterprise admins need to turn this on. On a Mac or Windows PC, the virtual machine is the default, and it keeps the code apart from your other software and from files you haven't added.